**`CLAUDE_CODE_DISABLE_FEATURE_FLAGS`**

`CLAUDE_CODE_DISABLE_FEATURE_FLAGS` is an environment variable added in version 2.1.319 of Claude Code, Anthropic's agentic coding tool. It stops Claude Code from fetching feature flags, and it does this without turning off telemetry. With fetching stopped, every flag uses its built-in default.